**Analytics > Claude Code: Productivity and Usage tabs**

Analytics > Claude Code, available to Claude Team and Enterprise organizations, has three tabs: Productivity, Usage and Value. Productivity shows PRs (pull requests) and lines of code with Claude Code, adoption, total PRs per user, suggestion accept rate, lines of code accepted, and a leaderboard with an option to export users. Usage shows users with skills, known MCP servers, top skills, top MCP servers, tool usage, feature adoption and sessions by agent type. Data on the Usage tab refreshes daily.